`auto-disabled: endpoint URL returned a redirect (3xx)` is the `disabled_reason` set on a Managed Agents webhook endpoint that answered a delivery with a `3xx` status. Anthropic never follows redirects when delivering these webhooks. The endpoint is disabled immediately, on the first attempt, and that delivery is not retried. The endpoint can be re-enabled from the Console, without replay of the events emitted in the meantime.